No waiting period separates a declined request for more usage from a Claude Enterprise member's next attempt. The one thing that prevents a new spend limit increase request is an existing request in `pending`. An admin who has a change of mind after declining does not need a fresh request either, since a direct raise of the member's limit remains possible whenever they choose. In the Spend Limits API, the status of the declined request is `denied`.